For a quick timeline of a recurring agent, print when each trigger happened and either the session it produced or the kind of error that stopped it. Claude Managed Agents (beta) stores these as the deployment runs of a scheduled deployment, and the Python method that walks through them is `client.beta.deployment_runs.list`.

```python
for run in client.beta.deployment_runs.list(
    deployment_id=deployment.id,
):
    print(run.created_at, run.session_id or run.error.type)
```

Passing `has_error=True` as well leaves only the failures, where `run.error.message` adds detail.